**Q: If `max_tokens` is larger than the room my prompt leaves, will a Claude 4.5 model always come back truncated?**

No, only when the reply really runs out of room. With Claude 4.5 models and newer, the Claude API accepts a request whose input tokens and `max_tokens` together exceed the context window size. Generation then proceeds, and the response stops with `stop_reason: "model_context_window_exceeded"` just in the case where the output reaches the window limit. A reply that finishes earlier never gets that stop reason. Two exceptions apply. Input that exceeds the window on its own gets a 400 `invalid_request_error` ("prompt is too long") on every model, and models earlier than Claude 4.5 return a validation error for the oversized sum by default.